**A conversation at the whiteboard about a silent Claude agent**

Two engineers were discussing an agent built on the Claude Messages API. It used thinking, which is Claude's reasoning during a task, and it called tools to reorganize a product catalog.

"It runs tool after tool and tells the user nothing," Priya said. "How would our code even notice that?"

Marek suggested a counter. "Each tool-calling step where the agent stays silent adds one. The count is how we recognize a quiet agent, and it's our cue to remind it about progress updates."

"And the reminder is what, exactly?"

"A turn-scoped system message. It's a system message scoped to a turn, and it asks Claude for an update. Anthropic has an example called 'Reminding a quiet agent to send progress updates' that pairs the counter with that message."

Priya wanted to understand the traffic before changing the loop. Marek pointed her to "Reading the requests of a Messages API tool loop". In that example, he said, one tool call involves two requests and two responses, and each is explained field by field.

She had one more concern. "Users send follow-ups. Can the agent hold on to what it worked out earlier?"

"It can," Marek said. "An agent that thinks across tool calls can keep its reasoning from one turn to the next. Anthropic's small inventory agent is built to do that, so we can study it before we write the follow-up handling."